Before Claude Cowork can build a /manager-review skill from a company's own documents, it needs four of them in one local location: the performance framework, rating definitions, review template and manager cycle instructions. That location, for example People/perf-cycle, is called the working folder, and access to it is granted in the Claude desktop app. The folder serves as both input and output, since the finished skill file is saved there too.